`API Error: No response from API` is the message Claude Code shows when a streaming request receives no response headers within the first-byte deadline, the limit on how long it waits for the API to start answering. Claude Code aborts that request without waiting out the full `API_TIMEOUT_MS` request timeout and resends it if the retry budget allows. When the retry misses its deadline too, the turn ends with this error, which reports each wait:

```text
API Error: No response from API (waited 3m, then 10m on the retry). If a proxy or gateway on your network holds responses until they complete, raise API_TIMEOUT_MS or CLAUDE_STREAM_FIRST_BYTE_TIMEOUT_MS to wait longer.
```